Before approving a tool for his team, an engineering manager asks how much of Zoom's Android documentation was actually gathered when the tool's reference notes were put together. He is looking at the Zoom plugin, a partner-built Claude plugin in Anthropic's knowledge-work-plugins repository that helps plan, build and debug Zoom integrations.

The plugin's Android Reference Map for the Zoom Meeting SDK gives him two numbers under the heading "Crawl Coverage Snapshot". Docs pages captured: `70`. API reference pages captured: `1003`. The map lists two sources: the docs at https://developers.zoom.us/docs/meeting-sdk/android/ and the API reference at https://marketplacefront.zoom.us/sdk/meeting/android/index.html. Most of the captured pages, then, are API reference pages. Because the figures are labeled a snapshot, he reads them as a record of what the crawl captured when it ran.